Cloud sessions in Claude Cowork keep running in the background, and the user can open one from any device to check its progress. Local sessions work differently: they need the Claude Desktop app open for the whole task and may end if the app closes or the computer sleeps. This describes the legacy Cowork setup, where **Chat** and **Cowork** are separate options. On Team and Enterprise plans, Cowork on the web and mobile needs the **Cowork in the cloud** setting, which is off by default on Enterprise.